**Q: We maintain a hand-edited config of what each Claude model can do, and it keeps going stale. Better approach?**

Query the Models API and drop the manual table. For every available model, it returns three things that your config probably tracks:

- `max_input_tokens`
- `max_tokens`
- a `capabilities` object

The two token fields give you the model's limits, and `capabilities` is how you discover programmatically which capabilities a model supports. Your code can read these values and check them before it uses a feature with a particular Claude model, which replaces the step where someone edits the config by hand.